**How many skills ship with the Agentforce ADLC plugin, and what are they called?**

Seven. The Agentforce ADLC (Agent Development Life Cycle) plugin in the Claude marketplace lists these skills:

- `agentforce-architecture-analyze`
- `agentforce-bot-upgrade`
- `agentforce-d360-analyze`
- `agentforce-generate`
- `agentforce-observe`
- `agentforce-persona-generate`
- `agentforce-test`

Between them they cover architecture snapshots of one agent, upgrading Einstein Bots, single-session analysis in Data Cloud, building and deploying agents, production monitoring, persona design, and test suites. The plugin's four agents, whose names begin with `adlc-`, and its two hooks are listed separately from these seven skills.